Which workspace a departing customer's requests should go through depends on how the platform will serve them next on Claude Platform. If the customer is moving to zero data retention (ZDR), the workspace for ZDR traffic is the one to use, unless the rules for stopping ZDR apply. Otherwise the requests go through the workspace without EFS. The platform doesn't stop sending the customer's user profile ID. Rerouting requests in this way is how a platform moves a customer's traffic off Enterprise Frontier Safeguards (EFS).